`Bash`, `Edit|Write`, `Edit, Write`, and `code-reviewer` are all exact-string values for the `matcher` field of a Claude Code hook, the field that filters when the hook fires. `Bash` matches the Bash tool, and on the `PreToolUse` and `PermissionRequest` events it also matches Monitor commands. `Edit|Write` and `Edit, Write` are equivalent: each matches either tool exactly. `code-reviewer` matches that agent type and no other.

```json
{
  "hooks": {
    "PostToolUse": [
      {
        "matcher": "Edit, Write",
        "hooks": [
          { "type": "command", "command": "/path/to/lint-check.sh" }
        ]
      }
    ]
  }
}
```